Writing a newsletter or email campaign for Brevo takes more than body copy, and one skill for Claude produces a draft that also has a subject, preview text, audience criteria and merge fallbacks, along with a review before sending. It is among the 12 skills in the Brevo Skills – Automations.app plugin, where it is listed as brevo-campaign-drafts.